A lab automation engineer has just unpacked a download that should let Claude Code convert cell counter exports into a standard format. Before he hands it real files, he wants to confirm that Claude Code has picked it up.

The `/skills` command is the check. After unzipping the Instrument Data to Allotrope skill into a new folder named `instrument-data-to-allotrope` inside `~/.claude/skills/`, he starts Claude Code and runs:

```
/skills
```

He looks for instrument-data-to-allotrope in the list. The installation is laid out correctly when the skill's `SKILL.md` file is at `~/.claude/skills/instrument-data-to-allotrope/SKILL.md`, so that is the path to compare against his folders. The skill converts raw laboratory instrument files, such as CSV, Excel and TXT exports, into Allotrope Simple Model (ASM) JSON or flattened 2D CSVs.